A build engineer named Tomasz wants to prepare restricted commands in one short-lived program, store them as text, and run them later from a job queue on Linux.

For large configurations that plan breaks. When Anthropic Sandbox Runtime (srt) wraps a command whose profile is too big for the command line, it keeps the mounts in an unnamed file held open by the wrapping process. The resulting string must run while that process is alive and before `cleanupAfterCommand()`, which releases the profile.

The host also has to cooperate. It needs a directory that accepts an `O_TMPFILE` file, which is `os.tmpdir()` or else `/dev/shm`, and a readable `/proc/self/fd`. Lacking those, srt refuses an over-long profile at wrap time and gives the reason; it never falls back to a named file. Profiles short enough for the command line involve none of this.